Oleg supports an older MCP server whose payroll-report tool takes a long time to finish. He wants to start it, follow its progress, and be able to stop it partway.

Because the server predates the 2026-07-28 revision, he connects in the MCP Inspector's legacy era, the default, and uses tasks. The **Tasks** tab appears when the server advertises `capabilities.tasks`. Oleg runs the tool with **Run as task** enabled, and the tab lists it. Four methods are involved:

- `tasks/list` populates the tab.
- `tasks/get` polls the task.
- `tasks/result` fetches the completed payload, and this call is blocking.
- `tasks/cancel` is sent when he clicks **Cancel**.

This flow is specific to legacy connections. A modern-era connection has no **Run as task** control, no `tasks/list`, and no blocking `tasks/result` call.